**Shrinking a threaded conversation: `compaction` block or DIY?**

Do it yourself. On the Claude Messages API, a request that carries the beta `thread` field together with a `compaction` block and the `compact-2026-09-04` beta header returns a 400. A message thread is also append-only, so its earlier turns can't be replaced with a summary.

Produce the summary in your code, put it in `messages` as an ordinary message, and open a new thread. Include `system` and `tools`, as in any create request, and send the `message-threads-2026-08-12` header. The relevant fields look like this:

```json
{
  "thread": {"type": "create"},
  "system": "<your system prompt>",
  "tools": [<your tool definitions>],
  "messages": [<summary sent as an ordinary message>]
}
```

Later turns continue from the `id` of this new response.